**Choosing where Claude Code shows diffs in a JetBrains IDE**

Once connected to a JetBrains IDE, Claude Code presents code changes in the IDE diff viewer instead of the terminal. Someone who wants them in the terminal runs `claude`, enters `/config` and chooses `terminal`; choosing `auto` sends them to the IDE. If the option is missing from `/config`, the session isn't connected yet, which is solved by starting `claude` in the JetBrains terminal or running `/ide` first. The option is labeled **Diff tool**, and its underlying setting is `diffTool`.